A cheaper model can produce a more expensive result. When the work involves complex reasoning, tokens spent on retries and extra human correction often push the cost of the finished task higher, according to Anthropic. Overprovisioning has its own cost: basic document processing never uses the capabilities paid for when a frontier model handles it. Anthropic made both points in "A guide to cost visibility and control in Claude," published in August 2026.